With her screening prompt for ride-share passenger feedback finished, a backend developer has one question left: what does the request to Claude look like in Python, and which model keeps it cheap?

Anthropic's content moderation examples, `moderate_message` (violation or not) and `assess_risk_level` (a 0 to 3 score), make the same call with the Python SDK:

```python
import anthropic

client = anthropic.Anthropic()

response = client.messages.create(
    model="claude-haiku-4-5-20251001",
    max_tokens=200,
    messages=[{"role": "user", "content": assessment_prompt}],
)
```

Here `assessment_prompt` is one string holding the instructions, the text to check, the unsafe categories and the requested JSON format. It travels as a single user message. The examples choose the Haiku model `claude-haiku-4-5-20251001` for lower costs and set `max_tokens` to 200. She can fill the prompt with each piece of passenger feedback and send it the same way.